`group_by[]` on the Cost API endpoint `/v1/organizations/cost_report` (part of Claude Platform's legacy Usage and Cost API for Claude Console organizations) splits costs by workspace or by description. Pass `group_by[]=workspace_id` for the first and `group_by[]=description` for the second. A response grouped by `description` also carries parsed fields such as `model` and `inference_geo`. Time buckets, the fixed intervals over which data is aggregated, come in one size on this endpoint: daily, written `1d`.